`frontend-scaffold-template/` is a React, Vite and Tailwind scaffold included in Anthropic's archived Long-Horizon Coding Agent Demo repository. The repository also contains `infrastructure/`, a CDK stack covering ECR, S3, CloudFront and IAM; `prompts/FRONTEND_AESTHETICS_GUIDE.md`, which gives UI design guidance; and a `Makefile` at the top level that holds all management commands, such as `make deploy-infra`, `make launch` and `make reset`.